Five Anthropic Terraform provider resources give a team a Claude API workspace and a CI identity: `anthropic_workspace`, `anthropic_service_account`, `anthropic_workspace_service_account`, `anthropic_federation_issuer` and `anthropic_federation_rule`. With them, a GitHub Actions run trades its OIDC token for a short-lived access token that acts as the service account in the workspace, so no credential is stored. The issuer's signing keys come from OIDC discovery. The membership and issuer look like this:

```hcl
resource "anthropic_workspace_service_account" "ci" {
  workspace_id       = anthropic_workspace.research.id
  service_account_id = anthropic_service_account.ci.id
  workspace_role     = "workspace_developer"
}

resource "anthropic_federation_issuer" "github" {
  name       = "github-actions"
  issuer_url = "https://token.actions.githubusercontent.com"
}
```